Finance/Payroll has a deadline in the international-expansion skill of Anthropic's employment-legal plugin: the first paycheck. Before then it must identify a local payroll provider, or confirm that the EOR (employer of record) handles payroll including local social contributions. It must also budget mandatory employer contributions and, if an entity is used, set up local banking. Legal's questions to it cover whether pension, social insurance and healthcare contributions are budgeted in the comp model, how equity grants will be administered, and whether anyone has modeled employer-side tax withholding at vesting.